An IT lead named Ravi was following a coworker's notes for putting Claude into his agency's Office apps. The notes said to open the Add-ins page under Settings, yet his Microsoft 365 admin center showed a page called Integrated apps in that spot.

Both routes work for the Claude for Microsoft 365 add-in, which is in early access in Claude for Government and opens Claude in a pane beside a workbook, document, or presentation. When the admin center shows **Integrated apps** instead of **Add-ins**, Ravi selects **Settings > Integrated apps**, then **Upload custom apps**, and picks **Office Add-in** as the app type. He supplies the manifest, the XML file that tells Office where to load the add-in, by uploading the copy he saved rather than typing its web address. Tenants in GCC, GCC High, and DoD use **Settings > Add-ins**, because Microsoft doesn't offer Integrated apps in those clouds.